Claude Code may ask you, once, in the terminal or the VS Code extension, whether to switch your saved starting permission mode to auto mode. You see this on a Pro, Max, Ultra, or Team plan, or in a session that doesn't fetch feature flags. Say no and nothing is modified. The setting in question is `defaultMode` in `~/.claude/settings.json`. When it holds a mode other than `auto` and is the only settings file defining `defaultMode`, sessions keep opening in the mode you chose.